Mireille writes firmware on an ultrawide monitor with her terminal stretched from edge to edge. When she asks Claude Code, Anthropic's agentic coding tool for the terminal, to explain a driver, the paragraphs run so far across the screen that she loses her place between lines. Shrinking the window would help, but it would also squeeze the tables and code listings she wants to see whole.

The answer is the `maxProseWidth` setting, added in Claude Code 2.1.282. It caps the width of Claude's prose in wide terminals, while tables and code blocks keep the full width. Mireille can leave her terminal as wide as it is and set `maxProseWidth` in her Claude Code settings. The explanatory text is then held to the cap, and her tables and code still use the whole terminal.